A QA engineer writes a Ruby smoke test that opens a streamed request to Claude and must not move on to the next step before the whole response has been read. His workaround is an empty loop, `stream.each { |event| }`, which reviewers keep mistaking for unfinished code.

The Anthropic Ruby SDK offers a method that states the intent. `MessageStream`, the object that `client.messages.stream` returns, has `until_done`, which blocks until the stream has been read to completion.

```ruby
stream = anthropic.messages.stream(
  max_tokens: 1024,
  messages: [{role: :user, content: "Say hello there!"}],
  model: :"claude-sonnet-5-6"
)

stream.until_done
puts("stream finished")
```

The `puts` line runs only after the stream has been fully read. If the test also needed the result, `accumulated_message` and `accumulated_text` block in the same way and return the `Message` object or the concatenated text.